Priya runs IT for a logistics company whose staff sign in to Claude Desktop on 3P through the Windows account picker. The warehouse software team now wants the same company connection in their terminals and asks why no picker appears there.

That picker belongs to the OS identity broker, the operating system's built-in Microsoft Entra sign-in component, and Claude Code in the terminal can't use it. Priya doesn't have to move Claude Desktop off the broker to help the team. If her organization manages Claude Code in the terminal from the Enterprise Admin Console and the connection's sign-in flow is `broker`, she can turn on **Allow Claude Code to sign in with the browser instead of the Entra broker**. Claude Code then signs in through the browser, and Claude Desktop continues to use the broker.